Section 2.3 Risk/Benefit Assessment, in the FDA clinical protocol template that ships with the clinical-trial-protocol skill in Anthropic's anthropics/healthcare repository, is a heading with no text of its own. The template directs that its content go under the subheadings below it, which discuss known risks and benefits, if any, to human participants. There are three: 2.3.1 Known Potential Risks, 2.3.2 Known Potential Benefits, and 2.3.3 Assessment of Potential Risks and Benefits.